**Q: Our company already has a Claude Enterprise organization. When we set up Claude Models on Google Cloud (Anthropic managed), it just attaches to that one, right?**

No, it doesn't attach. The setup steps for Claude Models on Google Cloud (Anthropic managed) create a brand-new Anthropic organization for your Google Cloud project. That organization stands apart from every Anthropic organization your company has today, and a Claude Enterprise organization is no exception.

So after setup you have your existing organization plus the new one tied to the Google Cloud project. When you click **Open Claude Console** on the Claude page in the Google Cloud console, the new organization is the one you're signed in to.